**My Claude Desktop tasks run `git` over SSH against Azure DevOps. Someone mentioned this might break in January. What's going on?**

They were right to warn you. Claude Desktop v19.39161.1 (December 17, 2026) announced that `git` over SSH with Azure DevOps and AWS CodeCommit could stop working as early as January 4, 2027. The recommended fix was to use `https://` URLs there, so switch those repositories away from their SSH addresses.

The notice was part of a wider deprecation for commands that run in chats and tasks. Connections from those commands to servers that support only the original Diffie-Hellman (DH), or only a DSA key, were deprecated with the same earliest stop date of January 4, 2027. Check any other old servers that your tasks reach as well.